`injection_location` set to enable only `header` narrows the exposure of an environment variable vault credential in Claude Managed Agents (beta). Most services read API keys from a header, whereas request bodies are often built from content the agent is working with and form the broader exposure surface. The key's own permissions are a second lever. An agent can do anything the key allows, so granting only the permissions it needs limits the damage if it behaves unexpectedly.